**Q: Shipping one app for iOS and macOS, and I'd rather not bundle an API key. What does Claude Platform offer, and is there a setup step?**

Use App Attest, the authentication method that lets an iOS or macOS app call Claude straight from the device. The setup involves registering your app.

App Attest gives your code a short-lived access token for one workspace in your organization, so there's no key to create, copy, or rotate. The token reaches Messages and token counting in that workspace, so check that those two cover what the app needs. App Attest is for iOS and macOS apps; a web version of your product should call the Claude API through your own back end.